**Q: What was Warp's pitch for building in the Claude API skill?**

Warp's argument was about not having to switch away from the tool. It said that developers "shouldn't have to leave Warp to look up Claude API parameters or caching rules." With the Claude API skill built in, Warp said, that knowledge is already present, and as a result "engineers stay in flow and ship faster." Warp made the statement as one of four tools, with CodeRabbit, JetBrains, and Resolve AI, that Anthropic announced were bundling the skill.